Real latency numbers for a Claude API application do not always require new, billed requests. If the application already records a timestamp for each call and keeps the `usage` object from each response, those records can be grouped by task and read as a latency profile at no extra charge. This unbilled evidence is the application's own timing logs, the cheapest place to look when finding where the time goes.